**Looking at my Claude Managed Agents charges, I see tokens and session runtime but nothing for containers. Is a container bill coming later?**

No, nothing is missing. The code execution tool has a billing model based on container hours, but Claude Managed Agents does not use it. Session runtime takes its place: $0.08 USD per session-hour, counted only while the session's status is `running`. Container hours are never stacked on top of that as a separate charge.

The two dimensions you see, tokens and session runtime, are the ones Claude Managed Agents bills on. As an illustration, a session with two hours of `running` time costs $0.16 in runtime, plus its tokens at the model's rates and $10 USD per 1,000 searches if it used web search.